Four stages take a Confidential Information Memorandum (CIM) for a company sale from raw inputs to a finished deliverable: collecting source materials, laying them into the standard CIM structure, writing under a set of drafting guidelines, and producing the output. This order is the workflow of cim-builder, a skill in the Investment Banking plugin found in Anthropic's anthropics/financial-services GitHub repository.